A 400 response when asking a Claude Managed Agents stream for live previews (events sent during generation) has two defined causes. One is naming an event type other than `agent.message` or `agent.thinking`, for example `agent.tool_use`. The other is sending more than 100 values in the request. The opt-in applies to a single stream connection, not to the session, and each desired event type gets its own repetition of the query parameter, which is `event_deltas[]`.